Suppose a member of an organization can sign in at academy.claude.com, work through courses, and earn badges, yet sees no way to ask Claude about a lesson, turn a passage into a diagram, or get quizzed on one. That is how Claude Academy looks when the organization has switched off its Claude-powered features. The control that governs them is the organization setting named "Claude in Academy", and turning it off hides those features without blocking sign-in, courses, or badges.